To keep the `ant` CLI polling on the host and still give agents their memory stores, a self-hosted Claude Managed Agents deployment changes what runs inside each session's sandbox. The CLI worker cannot mount stores, so the sandbox drops `ant beta:worker run --workdir <dir>` as its entrypoint while the host continues with `ant beta:worker poll --on-work`. The machine has to be Linux or macOS, not Windows (memory files are opened with `O_NOFOLLOW`), and `/mnt/memory` has to be writable. The replacement entrypoint is the SDK worker calling `EnvironmentWorker.handle_item()`, which services one already-claimed work item.